`files` and `omitted_files`, the two lists in the `files.json` index of a Compliance API ZIP archive of an Artifact version's files, have three limits. Together they list at most 21,000 files. None of the listed files is over 32 MiB. The `size_bytes` values of the entries in `files`, which are sizes before compression, add up to at most 1 GiB.